Bundle instructions in Claude Tag are fixed for a session once it has started. A running session keeps the instructions that it began with, so sending new `instructions` to Update Bundle doesn't alter a session that is already in progress. Update Bundle is part of the Claude Tag API, which is in beta and limited to Claude Enterprise organizations.